**Q: I'm new to this. What needs to be on my machine before Claude can import an Excel contacts file into TRES?**

For XLSX files, the tres-import-contacts skill of the TRES Finance plugin for Claude Code tells Claude to read the workbook in Python with the library openpyxl, pinned as `openpyxl==3.1.5`. If that library isn't installed, the skill instructs Claude to stop and display a message saying that openpyxl is not installed and asking you to run this command:

```
python3 -m venv .venv && .venv/bin/pip install openpyxl==3.1.5
```

CSV files are handled differently: the skill reads those with Python's built-in `csv` module.